**I've worked in university IT for years and I'm curious about the early days of Anthropic's higher-ed product. What came with it at launch, and which campuses had it?**

Claude for Education, Anthropic's version of Claude tailored for higher education institutions, launched with three things. It came with a feature called Learning mode, it introduced new programs for students, and it provided campus-wide access at three institutions. Those institutions were Northeastern University, the London School of Economics and Political Science, and Champlain College. Anthropic named these three campuses in its launch post, "Introducing Claude for Education," so the list describes where campus-wide access stood when the product was introduced.